**My service is written in Rust. Should I hand-roll HTTP calls and JSON structs for the Claude API?**

You don't have to. Anthropic publishes a Rust SDK, a library that gives Rust applications access to the Claude API. Two properties shape how you use it. It is async, so you `.await` each call, and the install steps pair it with the Tokio runtime. It is also typed throughout: each request you send and each response you get back has its own Rust type. A Messages request, for instance, is a `MessageCreateParams`, and a reply's content is made of `ContentBlock` values. Add it with `cargo add anthropic`. The SDK is in beta, so a minor release before version 1.0 may contain breaking changes.